One question in a machine learning engineer's internal test had stumped every model for months. The newest model just got it right, and he is unsure what the test is good for now.

Optiver met the same moment. Its market-data evaluation contains a pitfall in which nanosecond timestamps get rounded by floating-point conversion, and Claude Opus 5.5 found and handled it correctly. Rohan Mirchandani, Senior AI Engineer at Optiver, said it was a specific item that no prior model had picked up on during any eval. Since it was one of the last things models consistently failed, the analysis benchmark came near saturation, the point where little remains that models get wrong. Optiver planned to build a harder eval in the same domain, according to Anthropic's article "How to evaluate new models: four best practices from six teams."